**Giving every user in an organization the same MCP servers**

An organization that wants all its Claude Code users to have certain HTTP/SSE MCP servers got a managed setting for this on September 2, 2026, in version 2.1.259. Admins wrote entries the way they would in `.mcp.json`, but an entry naming a command to run was skipped, so servers defined that way could not be delivered through it. The setting is called `managedMcpServers`.